The technical director of a mid-sized studio is weighing whether an AI connection to the editor would be useful to all of his teams or only to the programmers. His artists, animators, UI designers and QA staff each work in different parts of Unreal Editor, so breadth is his main question.

According to its marketplace listing, the Unreal Engine Skills plugin for Claude Code exposes hundreds of tools across 30+ toolsets. They come through Unreal's ToolsetRegistry and reach Claude Code over the Model Context Protocol (MCP). The listed areas are actors, blueprints, materials, Niagara, Control Rigs, Sequencer, State Trees, widgets, Gameplay Ability System, automation testing, and more.

That list includes visual effects, animation, interface, gameplay and testing work. Access to it depends on the AllToolsets plugin and the ModelContextProtocol plugin both being enabled in Unreal Editor.